A `GET` request to `/v1/organizations/rbac_groups/` followed by a group ID fetches that one RBAC (role-based access control) Group from the Claude API. Written as a template, the route looks like this:

```
GET /v1/organizations/rbac_groups/{rbac_group_id}
```

This route is the Get RBAC Group endpoint, found among the beta organization endpoints in the Claude API reference. An organization has to be a Claude Enterprise organization to use it.